The time-configuration reference of the Claude for Manufacturing `onboarding` skill draws a distinction about where a time-configuration gap halts work. In its words: "Onboarding does not stop. The skill that would produce a wrong answer does." For example, if a system's timestamps carry no zone and none was declared, setup finishes anyway, and a skill later asked to correlate that system's data is the one told to refuse.